A real-estate marketplace has long run SPIRE together with its OIDC Discovery Provider, the helper that publishes the discovery document and signing keys. The author of a new listing-description writer that calls the Claude API has to tell the infrastructure team what to change on their side.

For Anthropic's Workload Identity Federation, such a deployment needs three things from SPIRE:

- A `jwt_issuer` server setting that matches the discovery URL. It becomes the `iss` claim in every issued token.
- A registration entry for the workload that calls the Claude API, here the listing writer.
- A way for that workload to fetch a JWT-SVID, SPIRE's signed identity token, with the Anthropic audience `https://api.anthropic.com`.

For the third item, the audience goes in spiffe-helper's `jwt_audience` or in the Workload API `FetchJWTSVID` call.